On Monday morning, a developer logged response times for a hotel booking assistant that uses the Claude API. On Thursday night he edits the setup, times it from his laptop, and finds numbers lower than those in Monday's spreadsheet. He is ready to credit his edit.

That comparison doesn't hold. Latency varies with traffic load and time of day, so an earlier number is never a valid baseline. The `/claude-api latency-optimize` workflow in the claude-api skill, which cuts time per completed task, makes every comparison within one run.

To do it correctly, he times the current setup beside the change, in the same run. Both versions handle the same tasks, for example one fixed list of booking questions, and both are sent from the same client. Monday's spreadsheet plays no part in the before-and-after figures.